A nightly agent that works on a GitHub repository, or reads a file attached to its deployment, limits the choice of environment in Claude Managed Agents (beta). The scheduled deployment, which creates a session at every cron firing, has to point its `environment_id` at a cloud environment. A self-hosted environment will not do for this job, because deployments that target one cannot use the `file` or `github_repository` resource types.